**The excluded set, including `arm: with-only`**

`arm: with-only` places a grader in the set that Claude Code's `claude plugin eval` excludes from scoring in a two-arm run (runs with and without the plugin). The set also includes every `tool_used` grader whose `tool` is `Skill`. It further includes every `regex` grader with `target: mock_calls` and every `llm` grader with `focus: mock_calls`, provided each mocked MCP server in the case is one the plugin declares. An exception applies when all of a case's graders fall in this set: they are scored normally, since nothing would be left to score.